**I turned on HIPAA in the Claude Console, so testing prompts with real patient records in the Console should be fine, right?**

That assumption mixes up two uses of the Console. Using Claude Console settings to switch on HIPAA readiness for your organization is supported. Sending protected health information (PHI) through the Console interface itself is a different matter, and HIPAA readiness does not cover it. The coverage applies to eligible features of the Claude API at `api.anthropic.com`, so the place where you enabled the arrangement is not a place to process patient records. Keep PHI out of anything you run through the Console interface.